**Q: I run Claude Code through Bedrock. After updating to 2.1.31 the prices vanished from the model selector. That's a bug, isn't it?**

It was deliberate. Claude Code 2.1.31 removed Anthropic API pricing from the model selector for users of third-party providers (Bedrock, Vertex and Foundry), and the changelog describes that pricing as misleading for those users.

Two other changes in 2.1.31 affected what you see on screen. PDF and request size error messages were improved to show the actual limits, which are 100 pages and 20MB. The release also added a session resume hint on exit, which shows how to continue your conversation later.